# Questions and Answers: Unavailable Meetings and Closed Connections in the Zoom Meeting SDK for Web

The answers below follow the Meeting SDK Web error reference in the Zoom plugin, a Claude plugin in Anthropic's knowledge-work-plugins repository.

**Why does the SDK say "Meeting does not exist"?**
That message belongs to errors 3001 and 3610. The usual causes are a typo in the meeting number, a meeting that was deleted, and confusion between Meeting ID and Meeting Number.

**Are Meeting ID and Meeting Number different values?**
No. The reference notes that the Meeting ID from the API and the Meeting Number shown in the client are the same.

**What does error 6603 mean?**
Its name is `BLOCKED_BY_HOST_ADMIN`. The host's admin has blocked the app's SDK Key, and the solution is to contact that admin to have it whitelisted.

**Can a user join after error 13208?**
No. `UNABLE_JOIN_ENDED_SIMULIVE` means the simulive webinar has ended, and an ended simulive cannot be joined.

**What fixes error 10000?**
An upgrade to the latest SDK version fixes it. `SDK_VERSION_UNSUPPORTED` means the version in use is no longer supported.

**How does a Component View app detect a closed connection?**
Component View, the form of the SDK that works through a `client` object, emits a `connection-change` event. A `payload.state` of `'Closed'` signals that the connection closed, and `payload.reason` says why.

```javascript
client.on('connection-change', (payload) => {
  if (payload.state === 'Closed') {
    console.error('Connection closed:', payload.reason);
  }
});
```